**How do I swap buckets on a live EFS workspace through the Admin API without data going somewhere I didn't choose?**

Leave the old bucket attached while you switch. For Enterprise Frontier Safeguards (EFS, in beta), register the new bucket, activate it, and then send the attach request (`POST /v1/organizations/workspaces/{workspace_id}`) with the new bucket's ID in `inference_data_privacy.safeguards_storage`.

Detaching the old bucket first is the mistake to avoid, because new Sealed Safety Data can then go to Anthropic-managed storage. Look at `transcripts_storage` too, the field for Transcripts and Safety Cases. If it names the old bucket, set it to the new bucket's ID in that same request.